**We've used semver for our MCP server all along and are on `2.1.0`. Someone published a backport labelled `v1.0`, and now the registry shows that as latest. Bug?**

It is a known pitfall of the MCP Registry (currently in preview), not a bug. `v1.0` is a prefixed version, which is allowed but does not conform to semantic versioning. When a server that uses semantic version strings publishes a new version that does not conform, the registry marks that new version as "latest", even if it would otherwise be sorted before your semantic versions such as `2.1.0`. Avoid the trap by keeping every `version` in `server.json` a valid semantic version once you have started using them.